**Can I cap how many turns Claude takes in claude-code-base-action?**

Yes. The Claude Code Base Action limits conversation turns through the `--max-turns` flag, which you place in `claude_args`, the input that passes arguments directly to the Claude Code CLI. This step, from the action's README, sets the limit to five turns:

```yaml
- name: Run Claude Code with limited turns
  uses: anthropics/claude-code-base-action@beta
  with:
    prompt: "Your prompt here"
    claude_args: |
      --allowedTools "Bash(git:*),Read,Glob,Grep"
      --max-turns 5
    anthropic_api_key: ${{ secrets.ANTHROPIC_API_KEY }}
```

The number after `--max-turns` is the limit, and 5 is the value used in the example. Because two flags are passed here, `claude_args` is written as a YAML `|` block with one flag per line.